Which fix goes first if an Owner, checking **Certificates** on a Claude Enterprise MCP tunnel's page after a connect token leak, finds that the tunnel's own certificate authority was revoked? The tokens do. Every cluster or host that used the leaked token gets its new connect token deployed, whether on Helm or Docker Compose. With that done, the engineer turns to the remaining task, replacing the revoked CA.